**`set_model` control request**

`set_model` is a control request that changes the model in Claude Code's headless and SDK sessions. Version 2.1.212 changed when it takes effect: the request is applied mid-turn. The next model round-trip uses the new model, even within the turn already in progress. Before that release, the switch waited for the next turn.